**What does the Human Resources plugin for Claude Cowork actually include? Is it only for hiring?**

It goes well beyond hiring. The Human Resources plugin for Claude Cowork contains 9 skills, and they span five areas of HR work: recruiting, onboarding, performance reviews, comp analysis, and org health reporting. Two of the skills relevant to making offers are `/draft-offer`, which drafts the offer letter with comp details and terms, and `/comp-analysis`, which benchmarks a proposed offer against your comp bands. If an admin manages plugins at your organization, the plugin may not be available to you yet.